The owner of a small online shop relies on Kakao services and wonders whether he can reach them while working in Claude, along with a few other outside tools, all from one place. PlayMCP, listed in the Claude marketplace on claude.com, addresses this question. According to the PlayMCP listing, users can add a variety of MCP servers to their toolbox and use them through the Connector. The listing says that these servers include Kakao services registered in PlayMCP, so the condition for the shop owner is that the Kakao service he wants is one registered there. The process it describes has two parts: he adds the MCP servers he wants to his toolbox, and he then uses those servers through the Connector. The toolbox can hold other MCP servers besides the Kakao ones.